**Why a Claude-made widget still runs its old version**

After a user asks Claude to change a home screen widget on Android, the new version normally installs with no action. It waits for the user if the widget has a scheduled task. It also waits if the request came from a different device and the widget relies on a connected app or Claude, or passes the user's text to a website. In those situations the earlier version stays active and the widget shows "Update." Extra access is requested before any update that needs it. This applies to custom widgets in Claude for Android, in beta for Pro, Max, and Ultra.